Carlos, the lone IT admin at a construction company on Claude's Enterprise plan, has checked the app-protection policy, Microsoft Entra admin consent and the network. A site manager is still signed out right after signing in to Claude for Intune, the managed version of Claude for iOS for organizations using Microsoft Intune.

His next step is Anthropic support, which can look up the cause. He includes three details: the employee's email address, the time the employee tried to sign in along with its time zone, and the app version. Support's reply may name the cause by an Intune error code. Code 225 means no policy, code 203 refers to consent, and code 200 means no license. If Carlos hears 200, for example, he checks whether the site manager has a Microsoft Intune license, which each Claude for Intune user needs.